A first-time contributor to the Anthropic SDK for Rust is naming a new public type by hand and cannot decide how to capitalize the abbreviation in it. REVIEW.md in Anthropic's anthropic-sdk-rust repository settles the question for new hand-written public names, parameters and options, and treats a word in the wrong case as an Important finding.

In PascalCase and camelCase, an initialism, meaning an abbreviation made of first letters, must be written like a word:

```
ApiKey
AwsClient
UserId
```

A product name that isn't an initialism must keep its capitals, as in `GitLab`.

The rule has exemptions. It does not apply to a name that overrides or implements an existing one, or to an option that is the same option on another client. Her type is new and fits neither exemption, so she writes the initialism like a word.